**Blocked on a company laptop**

Amara, a financial analyst, uses her employer's approved laptop, yet Claude's attempts to read her Outlook mail fail with AADSTS53000. She had linked her work account from a personal browser profile she keeps for hobbies.

The profile is the likely cause. When an organization applies a device compliance policy to Claude's Microsoft 365 connector, access is checked against a device record made at connection. That record is created only if the member's browser can prove the device to Microsoft Entra. A compliant device used with a browser profile that isn't signed in to the organization is treated as not compliant. Amara fixes the block by reconnecting from a device that meets the policy, in a browser signed in to her organization. Each member's most recent connection is the one that counts.